**Givebutter app for Claude: live data and permissions**

The Givebutter app connects Claude to an account on Givebutter, a fundraising and donor management platform for nonprofits. According to the app's Claude marketplace listing, Claude retrieves each answer directly from live Givebutter data. It also respects the existing account permissions, and the listing states the limit this way: "it can only access what your connected account can see."